**I assumed I SHA-256 the checkpoint body and verify, whatever the key type. That works for ECDSA, so why not for the `ml_dsa_65` key?**

The two algorithms sign different inputs. Checkpoints of the Access Transparency transparency log (beta, Compliance API) are signed over the note body, which is every byte before the blank line, and the key's `algorithm` sets the form:

- `ecdsa_p256_sha256` is an ECDSA P-256 signature, ASN.1 DER encoded, over the SHA-256 of the note body.
- `ml_dsa_65` is an ML-DSA-65 signature, as defined in FIPS 204, over the note body, with an empty context string.

Give your ML-DSA-65 verifier the body rather than its digest, and leave the context empty.